One week after a gym-membership app launched its class-reminder feature, the finance lead asks Omar why cancellations and revenue have not moved. Omar needs to explain which numbers take longer to show anything.

The write-spec skill in Anthropic's product-management plugin calls these lagging indicators, defined as metrics that take weeks to months to develop. It lists five, each with a guiding question. Retention impact asks whether the feature improves user retention. Revenue impact asks whether it drives upgrades, expansion or new revenue. NPS or satisfaction change asks whether it improves how users feel about the product. Support ticket reduction asks whether it reduces support load. Competitive win rate asks whether it helps win more deals.

Both numbers the finance lead raised fall in this group. For a one-week view, the skill's leading indicators, which change within days to weeks, are the closer fit.